**Glossary: tool use terms, illustrated with an insurance quote chatbot**

The entries use Anthropic's car insurance support example, which calls `claude-opus-5-6` through the Python SDK.

**Client-side tool use.** The Claude feature for a chatbot that must act or look things up dynamically instead of repeating fixed text. Claude picks the tool and supplies its arguments. The tool definition calculates nothing, so the application carries out the real work.

**`description`.** The text in a tool definition that explains the tool. For `get_quote` it reads: "Calculate the insurance quote based on user input. Returned value is per month premium." The first sentence gives the purpose, and the second says what comes back.

**`input_schema`.** The part of the definition that sets out the arguments. For `get_quote` it has `"type": "object"` and five properties, each with its own description:

| Property | Type | Description |
|---|---|---|
| `make` | `"string"` | The make of the vehicle. |
| `model` | `"string"` | The model of the vehicle. |
| `year` | `"integer"` | The year the vehicle was manufactured. |
| `mileage` | `"integer"` | The mileage on the vehicle. |
| `driver_age` | `"integer"` | The age of the primary driver. |

**`required`.** The list of mandatory properties in the schema. The quote tool names all five: `["make", "model", "year", "mileage", "driver_age"]`.

**`tool_use` block.** The content block in Claude's response that asks for a tool. The application reads its `name`, `input` and `id`.

**`tool_result` block.** The block that reports a tool's output to Claude, shaped as `{"type": "tool_result", "tool_use_id": tool_use_id, "content": f"{result}"}`. It sits inside a list that forms the `content` of a message with role `"user"`.

**`tool_use_id`.** The field in a `tool_result` block that holds a copy of the `id` from Claude's `tool_use` block.